**Q: We denied WebFetch in Claude Code's permissions, so the agent is cut off from the internet now, isn't it?**

Not completely. Anthropic's AI-native SDLC playbook points out that a tool-level deny on WebFetch doesn't stop a shell command from reaching the network. Claude Code's sandbox setting closes that gap with an OS-level domain allowlist, `network.allowedDomains`, which blocks egress outright. The playbook's managed settings example includes:

```json
{
  "sandbox": {
    "enabled": true,
    "failIfUnavailable": true,
    "allowUnsandboxedCommands": false,
    "network": { "allowedDomains": ["git.internal.example.com", "registry.npmjs.org"] }
  }
}
```

Two of these keys turn the sandbox into a gate. With `failIfUnavailable` set to true, Claude Code refuses to start when the sandbox cannot initialize. With `allowUnsandboxedCommands` set to false, a command that fails inside the sandbox cannot be retried outside it.